Now and then a beekeeping association's newsletter draft still ends abruptly, although the Python helper below is meant to finish long Claude Messages API replies.

```python
def get_complete_response(client, prompt, max_attempts=3):
    messages = [{"role": "user", "content": prompt}]
    full_response = ""

    for _ in range(max_attempts):
        response = client.messages.create(
            model="claude-opus-5-6", messages=messages, max_tokens=4096
        )

        full_response += next(
            (block.text for block in response.content if block.type == "text"), ""
        )

        if response.stop_reason != "max_tokens":
            break

        messages = [
            {"role": "user", "content": prompt},
            {"role": "assistant", "content": full_response},
            {"role": "user", "content": "Please continue from where you left off."},
        ]

    return full_response
```

The loop continues only when `stop_reason`, the field explaining why Claude stopped, is `max_tokens`. Every other value ends it, including `model_context_window_exceeded`, which also marks a truncated reply. When `max_attempts` runs out, the function likewise returns whatever text it has concatenated, finished or not. It can also lose text if the request enables Resumable Messages (beta); such requests should resume the turn instead.